**Q: Customer hits refresh mid-session while an agent is helping via Zoom Cobrowse. Recommended fix?**

A: Implement auto-reconnection. The Form Completion Assistant use case in the partner-built Zoom plugin lists "Customer refreshes page during assistance" among its common challenges, gives auto-reconnection as the solution, and points to an Auto-Reconnection Guide for the details. Zoom Cobrowse is the SDK that lets a support agent see and guide a customer's form in real time. The same use case handles the typed data with a different technique: it saves the form state to `localStorage` under the key `form_draft` before assistance and restores the field values when the page reloads.